**I've created an agent and an environment with Claude Managed Agents. How do I start an actual run in TypeScript, give it a readable label, and hand it my code?**

A run is called a session, and the TypeScript SDK creates one with `client.beta.sessions.create`. Point `agent` at the existing agent by ID and version, and set `environment_id` to your environment. The `title` field names the session, while `resources` attaches inputs such as a repository:

```typescript
const session = await client.beta.sessions.create({
  agent: { type: "agent", id: agent.id, version: agent.version },
  environment_id: environment.id,
  async_tools: { type: "enabled" },
  title: "Code review session",
  resources: [
    {
      type: "github_repository",
      url: "https://github.com/owner/repo",
      mount_path: "/workspace/repo",
      authorization_token: process.env.GITHUB_TOKEN,
      checkout: { type: "branch", name: "main" },
    },
  ],
});
```

Here `agent` and `environment` are the objects returned earlier by `client.beta.agents.create` and `client.beta.environments.create`. The agent must already exist before the session can be created.